**The wait tool on the Messages API**

The wait tool is a tool that you declare in the `tools` array of a Messages API request as part of async tools, which Anthropic launched on December 9, 2026. Claude calls it when it has nothing else to do or say until a result arrives. It pairs with an early answer to a slow tool call: your application immediately returns a `tool_result` block containing this field, Claude keeps working, and you send the real result once it is ready.

```json
"status": "running"
```

Support depends on the platform and the model.